Each check of your organization's Access Transparency log has to leave something behind for the next one: the checkpoint (signed log commitment) that passed, and a record of every event that passed. Storing those is the last of eight ordered steps. It comes after filtering the signing keys, obtaining the newest checkpoint, testing its origin line and then its signatures, proving the log only grew, proving each event's inclusion, and re-examining events seen earlier. Together these steps make up a complete verification run of the beta transparency log, read through the Compliance API.